# Worked example: planning an upgrade for a PDF-heavy C# service on Vertex AI

A team runs a C# service that sends large PDFs to Claude through Vertex AI. It uses version 0.5.0 of Anthropic.Vertex, the Vertex package in the Anthropic C# SDK, and wants lower memory use along with traces of SDK activity.

**Step 1: pick the target.** Version 1.0.6 (2026-12-09) reduced memory allocation for large image and PDF requests, so the team targets 1.0.6.

**Step 2: account for the breaking change.** The path from 0.5.0 to 1.0.6 crosses 1.0.0 (2026-10-21). That release added support for API version 2026-10-21 and flagged it as breaking. The team schedules a full test run before deploying.

**Step 3: expect different request text.** In 1.0.6, request bodies stopped writing `+`, `<`, `>`, `&`, `'`, backticks and most non-ASCII text as `\uXXXX` escapes. A prompt containing `R&D` now appears with a literal ampersand. The meaning of the JSON is unchanged, so only checks on raw request text need attention.

**Step 4: collect the traces.** Native OpenTelemetry tracing was added in 0.6.0 (2026-10-14), so it is part of the upgrade. To receive the SDK's spans, which are the timed records that form a trace, the team adds the `com.anthropic.sdk.csharp*` source to its tracer provider, the component that gathers spans.

**Step 5: switch tracing off where it is unwanted.** For a batch job that needs no traces, the team initializes the client with `OpenTelemetry = false`. Setting the environment variable `ANTHROPIC_OPEN_TELEMETRY=false` is the alternative.